**My session uses memory, so it needs the memory header, right?**

*A colleague and I disagree. I say any Claude Managed Agents request that touches memory should send `agent-memory-2026-07-22`, including the one that attaches a memory store to a session.*

Your colleague wins this one. In the Managed Agents beta, the header follows the endpoint being called, whether or not memory is involved. A session is one run of a saved agent configuration, and attaching a memory store to it counts as a session call. That request uses `managed-agents-2026-04-01`.

The value `agent-memory-2026-07-22` belongs on requests to the memory store endpoints themselves, which the Anthropic SDK exposes as `client.beta.memory_stores.*`. Don't settle the argument by sending both: on a memory store request, the pair returns a 400.